**Is there a quiet hour for long calls over a Claude Enterprise MCP tunnel?**

*My report-export tool takes about three minutes, which fits the time limit. If members run it overnight, can I skip handling interruptions?*

No hour is safe from interruptions. A three-minute tool does fit, since a tool call through a Claude Enterprise MCP tunnel can run for up to 240 seconds. Staying under that limit doesn't guarantee completion, though. The tunnel client, which connects to the tunnel and receives its requests, has its connections close routinely at any time of day, and any call in progress can fail at that moment. Longer calls face more of this risk. After a failure, the member or Claude has to send the call again, so build the export to be safe when it is called more than once.